An antiques-auction watcher saves each browsing conversation and resumes it the next evening. Tonight's new message is a single harmless sentence, but the request bounces immediately. The developer has inspected that last message three times and found nothing wrong with it.

The fault lies further back. With the browser use tool (`browser_toolset_20260801`), the Claude API checks the toolset entry in `tools` and every `tool_use` and `tool_result` block belonging to a member tool, such as `navigate` or `left_click`, across the entire conversation. This check happens before Claude runs, and one malformed block from any turn produces `invalid_request_error`.

The developer should go through the stored history rather than the newest turn. Typical culprits include a member result whose `"toolset_name": "browser"` was dropped when saving, a member call left without an answer, or a `browser_state` block with an empty `state_changes` array. Repairing that earlier block removes the cause.